**Computer use broke after upgrading to Claude Fable 5.2. Same `computer_20251124` tool, same beta header as on Claude Fable 5. A colleague on Amazon Bedrock sees no error. Why?**

The result depends on the platform. Claude Fable 5 accepts a `tools` entry of type `computer_20251124` along with its beta header. On Claude Fable 5.2, that entry returns a 400 error on every platform except Amazon Bedrock, which explains why your colleague isn't affected. Keeping the old beta header doesn't avoid the error elsewhere. Replace the entry by declaring the computer use toolset, `computer_toolset_20260801`, in your requests to `claude-fable-5-2`.